HIPAA status in Claude Managed Agents (beta) is set for the product as a whole, and that status is "not eligible." It applies to all Managed Agents sub-features. The agent toolset, meaning the built-in tools such as `bash`, `write`, `glob` and `web_fetch` that Claude uses within a session, is one of them and is therefore not eligible for HIPAA.